**One complaint, and a tempting global fix**

A franchise-consulting app built on Claude Opus 5.6 offers quick chat answers and detailed agreement reviews. After a consultant finds one review too brief, the team considers telling the model to write in full detail everywhere.

Claude Opus 5.6 writes more concisely than Claude Opus 5.5, but only in rare cases, such as legal review, is it too terse. Anthropic offers system prompt text for those cases that tells the model not to set itself a length target and never to shorten work by leaving points out.

In Anthropic's testing, the text made legal work more complete. It also made responses to legal and research tasks 25–35 percent longer and 15–25 percent more expensive. Don't add it by default. Here it belongs in the agreement-review system prompt, where detail was missing, and the chat prompt stays unchanged.